**Q: I'm a first-year banker, and most of my week goes to pitch books and getting ready for client meetings. Does Claude for Financial Services have agents for that?**

It has two, grouped under "Coverage & advisory" in the `anthropics/financial-services` repository. The Pitch Agent works end to end, going from comps, precedents and an LBO (leveraged buyout) analysis to a branded pitch deck. The Meeting Prep Agent produces a briefing pack before every client meeting. As with all agents in the repository, their output is draft work product staged for human sign-off, and the README says a qualified professional should review it.